The Valuation group in the initiating-coverage skill's chart set, defined in Task 4 in Anthropic's anthropics/financial-services repository, contains seven required charts. They are chart_28 DCF Sensitivity Heatmap, chart_29 DCF Valuation Waterfall, chart_30 Trading Comps Scatter Plot, chart_31 Peer Multiples Comparison, chart_32 Valuation Football Field, chart_33 Price Target Scenarios and chart_34 Historical Valuation Multiples. DCF means discounted cash flow, and comps are comparable companies.